A user asks when Claude Shannon was born, gets an answer built with the Claude API's web search tool, and then asks a second question. For that second request, the application must include the earlier assistant content blocks in the exact form it received them. The earlier search results return to Claude's context only because the API decrypts a value attached to each result. If that value is absent or changed, the request is refused with a 400 validation error. The value is the result's `encrypted_content` field.